**Why a browser agent can reach a host you never allowed**

An agent built on Claude's browser use tool opens an approved page, and the browser then loads a script from an unlisted host or follows a redirect there. The same can happen with images, clicked links and submitted forms. None of this traffic comes from a `navigate` call, and `navigate` URLs are the only thing seen by the URL policy (`url_policy` in Python, `urlPolicy` in TypeScript) of the beta SDK browser toolset. To stop those connections, set egress rules that limit where the container's network can connect.